`none`, nested under `items.inference_data_privacy.safeguards_storage` in the Anthropic Terraform provider's `anthropic_beta_workspaces` data source, means that the organization's zero data retention applies to the Workspace. This meaning holds even if External Storage is still attached. The parent attribute `safeguards_storage` reports where the data retained by Anthropic's safeguards systems for the Workspace goes, and its other two nested attributes are `external` and `internal`.